Both `data_controls` requests for Claude Models on Google Cloud (Google managed) are closed to a Console Admin API key. The first, `POST /v1/organizations/providers/google/projects/{project_number}/data_controls`, sets the encryption keys or buckets, and the second, `POST /v1/user_profiles/{user_profile_id}/providers/google/data_controls`, sets them for one user profile. Turning on **Allow API keys to perform sensitive actions** in the Claude Console doesn't open either one to that key. Use an access token: `org:admin` scope for the first request, and `user:developer` or `workspace:developer` scope for the user profile request.